After a successful trial in one group, a firm's chief operating officer has to spread the working setups to other teams without losing control of quality. Phase 3, Scale, of Anthropic's adoption roadmap in "Claude for the legal industry" describes how. Claude plugins and skills that worked during the pilot are rolled out to more teams through admin-managed plugin marketplaces. New hires benefit too, since they start on day one with already-encoded workflows and onboard faster. The guide also recommends that the team align on an intentional governance framework. That framework should settle how skills are quality-controlled, how they are tested before being rolled out, and how they are maintained after deployment so they stay up to date and functional.